With twenty minutes before a case meeting, a supervising attorney sees five legal citations in a student's intake write-up and has no research tool open. He needs to know which ones to check first.

The `/legal-clinic:client-intake` skill in Anthropic's claude-for-legal legal-clinic plugin requires a provenance tag, a marker of where a cite came from, on every statute, ordinance, regulation, rule or case citation in the Legal issues identified and Jurisdictional notes sections:

- `[user provided]`: the supervisor uploaded the text
- `[statute / regulator site]`: fetched that session from an official source
- a research-connector tag such as `[CourtListener]`: it came from a tool result in the conversation
- `[model knowledge — verify]`: everything else, and the default

A tagged cite looks like "RLTO §5-12-080 `[model knowledge — verify]`". The tags exist so that a supervising attorney who cannot verify a cite against a connector knows what to check first.